**Surely the lead has to declare the GitHub MCP server too, otherwise how would it pass access down to its researcher?**

Access isn't passed down to a predefined subagent, meaning a saved agent that the lead lists. In Claude Managed Agents (beta), each agent definition declares its own MCP servers, so put GitHub on the researcher alone. In Python:

```python
research_agent = client.beta.agents.create(
    name="researcher",
    model="claude-haiku-5-5",
    mcp_servers=[
        {"type": "url", "name": "github", "url": "https://api.githubcopilot.com/mcp/"},
    ],
    tools=[{"type": "mcp_toolset", "mcp_server_name": "github"}],
)
```

A lead agent that leaves the server out of its definition has no access to it. The credential takes a separate route: the vault named in the session's `vault_ids` supplies the GitHub credential to the researcher's thread. Omitting the declaration is therefore how you keep a server away from the lead while its subagent uses it.